A translator who localizes board-game rulebooks runs Claude from the terminal with the `ant` command-line tool. Her habit for confirming that a key was picked up is to add `--debug` and look for the `X-Api-Key` line. After installing `ant` 2.0.0, the first version to use API version `2026-10-21`, she cannot find that line.

The key is still being sent, now as a bearer token in the `Authorization` header. This holds for a key set in `ANTHROPIC_API_KEY` and for one piped to `--api-key-stdin`. The `--debug` request log continues to hide the key's value and prints the new header:

```text
# Before
X-Api-Key: <REDACTED>

# After
Authorization: Bearer <REDACTED>
```

She should look for `Authorization: Bearer <REDACTED>` from now on. If `--base-url` or `ANTHROPIC_BASE_URL` sends `ant` to a proxy that reads `X-Api-Key`, that proxy should be changed to read the key from `Authorization`.